# Design note for administrators: what managed settings in Claude Code do and don't fix

Managed settings are the values that an organization deploys to its Claude Code users. They rank above user and project files, with limits that a rollout should plan for.

**Timing.** A change doesn't necessarily appear in a session that is already running, because managed sources arrive on a delivery schedule. Ask a user who reports a missing change to restart and then run `/status`. A source name different from the one you edited means that a higher-priority source applies.

**Allow rules add up.** Your `permissions.allow` list doesn't replace the lists that users write. Claude Code merges the key across scopes, so your rules and theirs apply together. Setting `allowManagedPermissionRulesOnly` limits which of a user's own rules apply.

**The Artifact tool can't be forced on.** A managed `enableArtifact: true` gives way to `enableArtifact: false` or `disableArtifact: true` in any scope, and nothing re-enables the tool after that. This behavior requires Claude Code v2.1.242 or later.

**Embedding apps can take over model choice.** When an app runs Claude Code inside itself and sets `CLAUDE_CODE_PROVIDER_MANAGED_BY_HOST`, its model configuration displaces four keys from every managed source: `model`, `fallbackModel`, `modelPicker` and `modelOverrides`. It also displaces model-selection variables in your managed `env` block, for example `ANTHROPIC_MODEL` and the `ANTHROPIC_DEFAULT_*_MODEL` family. Your `availableModels` allowlist survives, with one exception: the app may supply a list of its own, and Claude Code then stops keeping the managed allowlist in force.